Founders and operators building on Claude in healthcare are the audience for the practical lessons on scaling agentic AI in one Anthropic session. Viewers also see Claude handle home care scheduling, intake, billing, compliance, and crisis management in real-time demonstrations, and both Zingage and Anthropic's Applied AI team take part in Q&A. These parts make up the webinar "From 0 to 1: How Zingage Built AI-Powered Home Care on Claude."